Between property showings, Lucía, a real estate agent on Claude's Max plan, wants a PDF summary made on her phone. She isn't sure whether the option for making documents is on and can't find it from the chat screen.

The option is **Code execution and file creation**, which lets Claude run code to generate Excel, PowerPoint, Word and PDF files. In Claude for iOS or Android, on the Free, Pro, Max and Ultra plans, it is switched from Settings:

1. Open the side menu.
2. Tap the gear, or your initials or photo, to open Settings.
3. Select "Capabilities."
4. Toggle **Code execution and file creation** on or off.

The same toggle serves both purposes, so Lucía can return to it later to disable the feature.